`claude-sonnet-5-5`, `claude-sonnet-5` and `claude-sonnet-4-6` are the Claude API model IDs for Claude Sonnet 5.5, Claude Sonnet 5 and Claude Sonnet 4.6 respectively. Each is used when a person names that version. Claude Sonnet 4.6 is a previous-generation Sonnet with a 1M context window, 128K maximum output tokens and support for adaptive thinking. An unversioned "sonnet" goes to `claude-sonnet-5-6` instead.